**Q: Can two binder-gauntlet steps go in one run?**

Yes, when both steps are light and one always follows the other. The binder-gauntlet step catalogue in Anthropic's life-sciences repository gives backbone generation followed by sequence design as its example, and writes the combined run in this form:

```
step-one && step-two
```

Here `step-one` and `step-two` are placeholders, not real commands. The actual invocations come from your `TOOLS.md`, the file that records how each tool is called on your machine or in your image. Sequence design suits this pairing because it typically takes only seconds to a few minutes per batch.